**Follow-up usage with four Claude cache breakpoints**

`cache_read_input_tokens` reports all previously cached tokens on a follow-up request in the four-breakpoint Claude prompt caching pattern: tools, instructions, RAG (retrieved knowledge base) documents and the previous conversation. This holds for Messages API requests that only add a new user message and move the fourth `cache_control` breakpoint onto it. `cache_creation_input_tokens` then covers the new user message and the previous assistant turn, which form the newly cached conversation segment. `input_tokens`, the tokens after the final breakpoint, remains near 0.